**Do you need Anthropic's list, your criteria, or neither?**

Look first at what Anthropic has communicated to your company about zero data retention (ZDR) for your customers, called end customers. If they're meant to apply to Anthropic directly, use the process "Let end customers apply for zero data retention." Written approval of your eligibility criteria means testing each customer against them, with Anthropic's eligibility list still consulted for whoever falls short. Lacking approved criteria, obtain the list. These are the routes through Claude Platform's end-customer eligibility check, which covers certain models.